**Why to resubmit paused batch requests right away**

By the time a Claude Message Batch ends, a paused request in it may have little time left to be resumed. Its response might have completed well before the batch did, and that completion is what began the 24-hour countdown. Create the follow-up batch promptly after retrieving results. The only deadline to meet is batch creation: the token doesn't have to remain valid past that point. This limit is the resumption token lifetime of Resumable Messages, a beta feature using the `resumption-2026-10-08` header.